Priya maintains a plugin that bundles skills for writing grant applications. It passed its first check and was listed months ago, so she assumed her bug-fix release would go straight out unexamined. Her co-maintainer asked whether approval was a one-time event.

For a plugin bundle it is not. Anthropic checks every submission to its directory, the catalog of plugins and connectors that people browse inside Claude, before listing it. A plugin bundle, meaning a plugin folder with skills, commands, agents, hooks and MCP server references, is then checked again with each new version. Every version gets automated validation and a security scan, including small fixes like Priya's. She can prepare by comparing her release against the plugin pre-submission checklist, which lists what validation checks.